**A workspace entry shows request and input token limits but nothing for output tokens. What applies to output?**

The organization's value applies. The workspace endpoint of Claude's Rate Limits API, `/v1/organizations/workspaces/{workspace_id}/rate_limits`, reports only overrides by default, and that rule holds for each limiter type inside a group. Consider this `limits` array:

```json
[
  { "type": "requests_per_minute", "value": 1000, "org_limit": 4000, "source": { "type": "workspace" } },
  { "type": "input_tokens_per_minute", "value": 500000, "org_limit": 10000000, "source": { "type": "workspace" } }
]
```

This workspace overrides requests and input tokens. Since `output_tokens_per_minute` is missing, it has no override there and inherits the organization's figure for the group. Overriding some limiters in a group doesn't remove the others. Request `include_inherited=true` to see the inherited number in the same entry.